**Question:** I'm building a browser automation agent with Claude on Amazon Bedrock's `bedrock-runtime` endpoint, and I might add desktop control later. I figured I'd have to choose one model for browsing and another for the desktop. Is that right?

**Answer:** One model covers both jobs. On `bedrock-runtime`, the computer use toolset and the browser use toolset run on an identical set of models. That set is limited to select models, so confirm yours in the Amazon Bedrock (`bedrock-runtime`) entry of the browser use tool's availability list. Both toolsets are offered through the InvokeModel API. You enable one by putting an entry in the request's `tools` array: type `browser_toolset_20260801` gives you browser use, and type `computer_toolset_20260801` gives you computer use.